When a Bundle was attached to a Slack channel or workspace is recorded in `created_at`, one of five String attributes that describe each attachment in the Anthropic Terraform provider (public beta). The remaining four are `id`, `slack_channel_id`, `slack_workspace_id` and `type`. All five are read-only, and the `anthropic_beta_claude_tag_bundle_targets` data source delivers them once per result in its attribute list called `items`.

```hcl
data "anthropic_beta_claude_tag_bundle_targets" "history" {
  bundle_id = "capp_..."
}

output "attached_times" {
  value = data.anthropic_beta_claude_tag_bundle_targets.history.items[*].created_at
}
```